# Choosing an attribute for usage queries across terminal, Claude Desktop and Cowork

Sessions signed in through the Claude apps gateway label their OpenTelemetry exports with identity attributes. The right one to query depends on the question.

**Usage for a person whose email is stable: `user.email`.** Claude Desktop and Cowork stamp it alongside `enduser.id`, and terminal Claude Code sessions stamp it too, so a single query spans all three. The gateway server must run Claude Code v2.1.265 or later.

**Usage for a team: `user.groups`.** The value is the user's identity provider (IdP) groups, separated by commas, and one query again covers terminal, Desktop and Cowork. Besides v2.1.265 on the gateway server, each developer needs Claude Desktop 1.24012 or later. Expect gaps: if a user's list is over 255 characters once percent-encoded, or any group name holds a comma or equals sign, the gateway sends no `user.groups` on that user's Desktop and Cowork telemetry. It never shortens the list, and the user's terminal exports still include all of it.

**Usage for a person whose email may change: the subject.** The IdP's `sub` claim stays the same across an email change. Desktop and Cowork report it as `enduser.sub`, which requires Claude Code v2.1.274 or later on the gateway server. Terminal sessions report the identical value as `user.id`. Match `enduser.sub` on Desktop and Cowork records against `user.id` on terminal records to see that person's usage in one place.

**The query to avoid: `user.id` everywhere.** On Desktop and Cowork exports, `user.id` is an anonymous identifier and not the subject. Filtering all records on it finds the person's terminal activity and misses the rest.